Suppose the key for your organization's LLM gateway proxy is stored in a vault, and you use Claude Code from Bash or Zsh. Create `~/bin/get-gateway-key.sh`, have it output nothing except the key, and mark it executable:

```bash
#!/bin/bash
vault kv get -field=api_key secret/llm-gateway/claude-code
```

For Claude Code to run that script and use its output as the credential, the path goes into `~/.claude/settings.json` under the `apiKeyHelper` key:

```json
{"apiKeyHelper": "~/bin/get-gateway-key.sh"}
```